**The Economist - Graphs plugin for Claude: current numbers only, or trends over time too?**

Both, with one condition attached to the trends. The listing for The Economist - Graphs in the Claude marketplace states: "The tool returns the latest figures and analyses trends where time-series data are available." Time-series data means the same measure recorded at several points in time. So the plugin returns the most recent figures from The Economist's Trump tracker, which covers the president's popularity, while its trend analysis depends on such a series existing for the measure you ask about. The listing does not spell out which measures have time-series data.